Daniel is a freelance media consultant who works for several businesses. Reading through a marketing plugin's tools for Claude, he wants to pick out the ones that refer to workspaces before he adds it.

In the Claude marketplace listing for Funnel, a plugin for cross-channel marketing analytics across 600+ connectors, three tools have a workspace in their names:

```
list_workspaces
load_workspace
get_workspace_context
```

Their names point to listing workspaces, loading one and getting its context, though the listing gives the names without descriptions or parameters. None of the three carries the `measurement_` prefix that 13 of Funnel's 24 tools share. Daniel can find them on the plugin's page at claude.com/marketplace/plugins/funnel under the heading "Tools".